Owen approved a broad wildcard for his company's cloud domain so that Claude Code's sandboxed scripts could reach many subdomains without asking. One subdomain under that wildcard should stay off limits, and he doesn't want to replace the wildcard with dozens of single hosts.

Claude Code's `sandbox.network.deniedDomains` setting blocks domains for outbound traffic from sandboxed commands. A denied domain stays blocked even when an entry in the `allowedDomains` allowlist matches it too, so the wildcard can remain:

```json
{
  "sandbox": {
    "network": {
      "deniedDomains": ["sensitive.cloud.example.com"]
    }
  }
}
```

The value is an array of strings, each a domain, wildcard pattern, or IP literal with an optional `:port` suffix, in the same wildcard, port, and IPv6 syntax as `allowedDomains`. It is unset by default and can go in a user, project, local, or managed settings file.